Being told that `ANTHROPIC_API_KEY`, `ANTHROPIC_AUTH_TOKEN`, or `apiKeyHelper` is not used, with no hint of which one your session actually has, points to an older Claude Code build. On a machine where policy requires the Claude apps gateway sign-in, versions v2.1.261 to v2.1.283 listed all three possibilities at startup. A user unsure which to remove can install v2.1.284 or newer and launch `claude` again, since the newer Cloud gateway startup message names the credential that's configured.